`.mcp.json` is a config file, placed at your project root, that wires Claude Code into GitHub, Jira, Linear or whichever issue tracker you use. It sets up MCP connectors, which link Claude to outside tools, and one file is enough. With it in place, you can ask "what's the top-priority issue assigned to me?" and then say "go ahead and fix it" in the same conversation, without pasting any tickets.